During a migration to Zoom, Samuel, a voice engineer at a logistics firm, wants a report on the numbers that were ported over and on the SIP groups and trunks in the account.

The Setting tag of the Zoom Number Management API provides four operations for this, all of them GET. The Zoom plugin in Anthropic's `anthropics/knowledge-work-plugins` repository lists them:

```
GET /number_management/ported_numbers/orders            Listportednumbers
GET /number_management/ported_numbers/orders/{orderId}  Getportednumbersdetails
GET /number_management/sip_groups                       ListSIPgroups
GET /number_management/sip_trunks                       ListBYOCSIPtrunks
```

The first lists ported numbers, and the second returns ported number details for one `orderId`. The third lists SIP groups, while the fourth lists BYOC SIP trunks. Despite its name, the tag contains no POST, PATCH or DELETE operation in the inventory, which suits Samuel's report. Each path follows the base URL `https://api.zoom.us/v2`.